A fund analyst opens a model, finds past and forecast years side by side, and hunts for the place where the forecast drivers are written down.

In Task 2 (Financial Modeling) of the initiating-coverage skill, from Anthropic's anthropics/financial-services repository, 3-5 years of actuals go directly into the Income Statement, Cash Flow Statement and Balance Sheet tabs. Historical years sit in columns, and projected years follow. Claude calculates historical trends to inform the projection assumptions: revenue CAGR, margin progression, OpEx leverage, working capital patterns and CapEx as % of revenue.

A note in Step 1 says assumptions are documented directly in each tab as blue text inputs, not in a separate tab. By that note, she should look for blue figures on the tab she is reading. Step 2 words this differently, saying to link revenue projections to an Assumptions tab.